**Q: The Xata plugin for Claude bundles several connectors, right? One for Postgres branches, another for schemas, and so on?**

No. Under "What's included," the Xata plugin's page in the Claude marketplace lists a single item: a connector named Xata, which connects to `api.xata.tech`. Branches and schemas do not get connectors of their own. The plugin's description names projects, Postgres branches, schemas, data, and platform resources as the things it manages through the Xata MCP server, yet only that one connector appears among its contents. If you are checking which address the plugin's connector reaches, the host shown on the listing is `api.xata.tech`.